**Q: I want Claude's help wiring up a third-party API, but I'm lost on where I'd even talk to it. What are my options?**

Anthropic's October 27, 2025 article "How to integrate APIs seamlessly" describes two. Claude.ai is a free web interface, reachable from any browser, desktop or mobile device, where you can paste API specifications, explore authentication flows, and get integration guidance with specific failure scenarios to prevent. Claude Code is an agentic terminal tool that works directly in your development environment. According to Anthropic, it autonomously analyzes entire codebases, generates clients with comprehensive error handling, and implements authentication flows that match the patterns your project already uses.